A chief of staff spends each morning assembling a summary for the chief executive from four different systems, and she asks whether anyone has automated that. Anthropic's case study on Athena Intelligence describes such a case at a Fortune 500 company. Its legal, HR and finance teams had invested millions in competing platforms that couldn't deliver insights from fragmented legacy systems. In four weeks, Athena deployed a custom workflow solution, multi-department KPI dashboards and a CEO productivity agent, replacing a competing platform that had required 12+ months of implementation. The agent pulls from email, calendar, CRM and financial reporting systems simultaneously to produce a daily executive briefing. It was configured through natural language prompts instead of custom code.